The default retry policy of the Anthropic Go SDK allows up to two retries, so a call makes at most three attempts in all. For most methods, `client.Messages.New()` among them, the policy covers connection errors, timeouts, 408 Request Timeout, 409 Conflict, 429 Too Many Requests and 5xx server errors. Some create methods, such as `client.Beta.Agents.New()`, are retried in fewer cases to avoid duplicate resources: only after a 429 response, or when the SDK can't connect and so never sends the request.